**I'm reviewing the Terraform that Claude Platform gives customers for Enterprise Frontier Safeguards storage. How is the S3 bucket configured, and could a stray `terraform destroy` wipe it?**

The Enterprise Frontier Safeguards (EFS) Terraform setup file configures the customer-held bucket with `BucketOwnerEnforced` object ownership and versioning `Enabled`. All four public access blocks are on: `block_public_acls`, `block_public_policy`, `ignore_public_acls` and `restrict_public_buckets`. Default encryption is `aws:kms` with the KMS key that the file itself creates, and `bucket_key_enabled = true`.

Those settings, the lifecycle configuration, the S3 Inventory configurations and the bucket policy are marked `prevent_destroy`, as are the bucket and the key. Terraform refuses any plan that deletes or replaces them, `terraform destroy` included, as long as their blocks remain in the file. Deleting a block removes that protection: the next apply destroys what it described.